**`eligibility_lists.list` in the Anthropic Python SDK**

`client.beta.user_profiles.eligibility_lists.list` is the beta method with which a platform gets the ID of Anthropic's newest eligibility list for Enterprise Frontier Safeguards (EFS). The ID starts with `elst_`. Each entry in `page.data` has `id`, `file.size_bytes` and `file.sha256`. The eligibility check for end customers on Amazon Bedrock is the same as on Claude Platform.

```python
client = anthropic.Anthropic()

page = client.beta.user_profiles.eligibility_lists.list(
    policy="efs_edc_20261119",
    limit=1,
)

for version in page.data:
    print(version.id, version.file.size_bytes, version.file.sha256)
```